**Briefing: four limits of `/ip-legal:cease-desist`**

Teams adopting the ip-legal plugin from Anthropic's claude-for-legal repository should know where its cease-and-desist skill stops. The skill has a send mode for drafting a demand letter and a receive mode for triaging one that arrived. Among the things that it states it does not do are the following four.

1. **It does not send the letter.** The skill's work is drafting only. Delivery belongs to the user, who sends the letter after approval.

2. **It does not research citations.** Where a draft needs legal authority, the placeholder remains unless one of two things happens: the user provides the authorities, or a connected research tool returns them. The skill's stated reason is that inventing citations is professional responsibility exposure.

3. **It does not bypass the gate.** Send mode has a gate, a pre-delivery checkpoint that runs before any final draft is written to disk, and the skill says it runs every time. No `--skip-gate` flag is provided. The skill adds that even with such a flag, it would log the skip in the draft file.

4. **It does not make the matter-creation call.** When an incoming letter has no matter yet and the matter is material, Claude is told to offer this command pre-populated:

```
/ip-legal:matter-workspace new <slug>
```

The offer only surfaces a recommendation. Whether a matter is created is the user's decision.